**My app forwards customer chat messages into a Managed Agents session. Will the `auto` policy know those come from customers and not from me?**

It treats them as yours. In Claude Managed Agents (beta), `auto` is the permission policy under which the server evaluates each tool call, and it takes the text of `user.message` events as your instruction, relayed end-user text included. The description in a `user.define_outcome` event is handled the same way.

Earlier tool results are another input: `auto` can read them, and their text can sway how the server judges a later call. For a tool that customer text or tool-result text shouldn't be enough to run, use `always_ask`. With relayed end-user text, that is the recommendation for `bash`.